**Capping what an approvals policy costs**

To cap classifier runs from a Claude Approvals policy, choose **Edit spend limit** in the menu of the Approvals row under **Services**; that row arrives unlimited. To cap reviews, use the same command on the **Claude Code Review** row, whose limit counts policy-started reviews and other Code Reviews together. The organization-wide spend limit for usage credits applies to Approvals as well. Reseller-billed organizations request a limit from their reseller. For other organizations, an Owner sets these at claude.ai/admin-settings/usage, the **Organization settings > Usage** page.